**A channel shows `enabled: false` in the Claude Tag API. How can I tell whether the channel turned Claude off or something above it did?**

Read the channel with `include_inherited` set to `true` and check the `type` of the matching entry in `sources`. `slack_channel`, with a `slack_channel_id`, marks the channel's own value. `slack_workspace`, with a `slack_workspace_id`, marks a workspace value. `slack_default` points to your organization's Slack defaults, set in claude.ai. `default` is the built-in value, used because no level sets one. Here the workspace turned Claude off:

```json
"enabled": {
  "type": "slack_workspace",
  "slack_workspace_id": "slws_011CZkZnWa7xPc3uJfZe5LgT"
}
```

The API is in beta and limited to Claude Enterprise organizations.